clinical-note-extract, a skill in Anthropic's experimental Claude for Healthcare plugin, ships with material for a trial run in its `assets/` folder: `sample-note.md`, a synthetic pulmonology note, and two sample schemas, `pft.json` and `ade.json`, under `sample-schemas/`. A schema lists the variables to extract from a note. The README suggests this prompt to try the skill:

```
Use clinical-note-extract on the sample PFT case
```